An online bookstore's platform team is writing a nightly job that collects changes to security sign-offs in its Claude organization. Before coding, the developer needs to know which credential to request from the administrator.

These changes come from the Activity Feed, part of the Compliance API. The feed records changes to attestations, the values saved for security controls on the Security posture page. Reading those events depends on three things:

1. The Compliance API is enabled.
2. The job holds a Compliance Access Key that covers the organization in question.
3. That key has the `read:compliance_activities` scope or the `read:org_audit` scope. One of the two is enough.

So the developer asks for a Compliance Access Key covering the bookstore's organization, with either scope. Enabling the Compliance API matters for history too, because changes made while it was off are never added to the feed later.